Before a design review, a software architect named Tomasz needs to gather background on an older service: which third-party components it uses, how it was scanned in the past, and what threat analysis exists. His organization keeps these records in the Conviso Platform, and he asks whether an assistant could look them up.

The read tools of the Conviso MCP Server, a Claude marketplace plugin, cover all three. The server exposes the platform to MCP clients, meaning applications that call an MCP server's tools. Its read tools reach SBOM (software bill of materials) and supply-chain components, scan histories and threat-model artifacts. They also cover companies, projects, issues, assets, tickets, requirements, applications, and AI-pentest artifacts and executions.

Tomasz can add the plugin with the "Add to Claude" button on its marketplace listing, where `get_scan_histories` appears among the tools.